**Q: How many questions can one Praxis AI professor twin end up fielding?**

One reported example reached 2,000 student questions per week. According to Anthropic's case study on Praxis AI, that volume was handled by the digital twin of a social sciences professor at one university. A digital twin is a virtual teaching assistant that Praxis builds with Claude in Amazon Bedrock to support students on demand. The case study says the twin's answers led to an average grade increase from a C to a B. The weekly figure describes that one professor's twin.